**The three questions for a new Claude product**

The three questions are a check that a Claude Enterprise administrator runs again for every new Claude product:

1. "Who gets it?"
2. "What does it carry?"
3. "Does it move risk?"

Together they cover nearly every new arrival. The exception is a genuinely new kind of product, meaning one that works somewhere the existing controls do not currently look. Such a product can add a question of its own, as agent surfaces did when they added task-scoping to spend guidance.